Who can alter a service secret that an administrator entered by hand for Claude to use from Slack? Unless the credential is read-only, anyone with a suitably scoped API key can update it or delete it, even though it was never added through the API. The scope that grants this reach over Claude Tag Bundle credentials is `write:claude_tag`, so restrict who has keys with it. The Claude Tag API is in beta and serves Claude Enterprise organizations only.